Connecting a company-owned bucket looked like a pure infrastructure ticket to the developer of a biofuel startup's internal process-engineering assistant, so he assigned it to the cloud team and told no one else.

For Enterprise Frontier Safeguards (EFS), in beta on Claude Platform on AWS, customer-owned storage reaches beyond infrastructure in two ways. First, it can permanently turn on Access Transparency, the record of Anthropic personnel access to the data it covers. Second, it needs Anthropic Human Review to be off, which means people at the startup must review Safety Cases themselves. Since storage isn't an optional step of EFS, the developer should reopen the ticket, flag the permanent change, and name the colleagues who will act as reviewers before the bucket goes into use.